Opus and Fable, two models in Anthropic's Claude lineup, both excel at coding, long-running agents and knowledge work, so the choice between them may not seem clear. Anthropic's July 24, 2026 model selection article says that in real-world situations larger models such as Fable tend to have more wisdom, creativity and writing skill, despite benchmark scores similar to those of models such as Opus. Its rule of thumb depends on testing: if evals or internal testing show Opus struggling on some tasks, Fable is the answer. If Opus already clears the quality bar, its speed and price profile may make it the better choice.